More throughput or a higher tier on Claude Platform on AWS can be requested by two routes. Contacting your Anthropic account representative or Anthropic support is open to everyone, and it is the only route when HIPAA readiness, Zero Data Retention (ZDR), or customer-managed encryption keys (CMEK) are in place; those organizations get **Contact sales** or an error on sending, whatever IAM actions they hold. Other organizations can sign in to the Claude Console as Admin, open `platform.claude.com/spending/rate-limits`, and use **Request higher limits**. Complete all fields and click **Send request**, at most once every 24 hours. The reply goes to the contact email.